Sunny, partly_cloudy, overcast and stormy are mood tiers that summarize service health on a status canvas. In the fictional web shop's ONCALL.md they are bounded by checkout error rate and decline rate versus baseline; sunny, for example, is an error rate < 0.5% and stormy is > 2%. The weather skill takes those boundaries from the policy file and does not make up its own. Updates come more often while a page-severity or other incident is open than during quiet periods. This opt-in routine is the weather report of Anthropic's oncall-kit.